**`partial_key_hint`, `principal` and `scope` in List API Keys**

`partial_key_hint`, `principal` and `scope` are fields on the key object in the example response of the Claude API's beta List API Keys endpoint, `GET /v1/organizations/api_keys`. The hint shows the key in shortened form. `principal` has the type `user_actor` and a `user_id`, and `scope` has the type `workspace` and a `workspace_id`.

```json
{
  "partial_key_hint": "sk-ant-api03-R2D...igAA",
  "principal": {
    "type": "user_actor",
    "user_id": "user_01WxYzAbCdEfGhJkMnPqRsTu"
  },
  "scope": {
    "type": "workspace",
    "workspace_id": "wrkspc_01AbCdEfGhJkLmNpQrStUvWx"
  }
}
```